**The confidence intervals for my two hillclimb variants overlap, so the change did nothing, right?**

Overlap alone does not show that. In hillclimb eval reports (state schema v2), a `SplitScore` carries a score with optional `ci_lo` and `ci_hi` bounds, and comparing two of those intervals is an unpaired comparison. Each interval includes the variance between cases, such as the spread between easy and hard prompts.

A `PairedDelta` subtracts the reference's mean from the variant's mean on each shared case and then computes the interval over those differences. Between-case variance cancels, which makes the paired comparison more powerful. Two unpaired intervals can therefore overlap while the paired delta is clearly non-zero. Check the paired delta's `significant` flag, which is true when its interval excludes zero.